Every co-investigator on a dermatology study has asked to add a favorite extra outcome, and the medical writer assembling the protocol now has a list of twenty. She needs a reason to push back.

The NIH/FDA clinical protocol template in the clinical-trial-protocol skill of Anthropic's anthropics/healthcare repository supplies one. It recommends that the list of secondary endpoints, the measurements that support the primary result or show additional effects, be short. Its reason is statistical: the chance of demonstrating an effect on any secondary endpoint, after appropriate correction for multiplicity, "becomes increasingly small as the number of endpoints increases." The template also says primary and secondary endpoints should be adjusted for multiplicity.

So she tells the group that each addition lowers the odds for the whole list, and asks them to agree on the few secondary endpoints that matter most.